**`aws bedrock list-foundation-models`**

The AWS CLI command `aws bedrock list-foundation-models` lists the Anthropic models available on Bedrock in a given region, as recorded in the evaluation of the Claude Cookbook's Retrieval Augmented Generation (RAG) guide, published July 2, 2024. The `--region` parameter selects the region, for example `us-west-2`, and `--by-provider anthropic` selects Anthropic as the provider. A query parameter, not included below, is added to return the model IDs.

```
aws bedrock list-foundation-models --region us-west-2 --by-provider anthropic
```